# Troubleshooting: the MCP Inspector cleared a token but did not revoke it

**Symptom.** You cleared OAuth state for a remote MCP server, either with **Clear OAuth state and disconnect** (the action that the web client's Connection Info panel offers for the active server) or from the **Auth** tab of the terminal interface (TUI), which clears state the same way. The Inspector reports that the token was cleared without being revoked.

**Cause.** The token is bound to a different issuer than the revocation endpoint. An issuer is the authorization server that minted the token. To revoke, the Inspector consults the authorization-server metadata saved during the OAuth flow, discovered metadata included, and proceeds only if the endpoint can be shown to belong to the minting issuer. Without that match, revoking would mean delivering the token to a server that never issued it, so the Inspector removes its stored copy, skips revocation and tells you.

**What it means.** The report describes intended behavior. The local state is gone, and the Inspector has not revoked the grant.

**Checking beforehand.** Press `a` in the TUI to open the **Auth** tab before clearing. It shows the fields found in the web Connection Info panel: authorization status, client registration type, client ID, granted scopes and access token. It also lists the token's decoded, unverified claims, among them the issuer.

**A second reason for no revocation.** Look at the server's **Revoke tokens on clear** setting. When it is off, clearing from the web client or TUI leaves the grant unrevoked.